**Q: My understanding is that every visual in a math plan from `k12-lesson-plan-creation` gets printed on the student worksheet. Is that how it works?**

Not every one. Anthropic's `k12-lesson-plan-creation` skill requires each math lesson to include at least one visual scaffold registered in `shared`: a `data_table`, a `number_line` or a `fill_table` organizer. That scaffold is pulled into the lesson plan with the teacher-facing rationale beside it. Whether students also see it depends on what it is. A blank `fill_table` that students complete belongs on the worksheet, and so does a `number_line` that they mark. A worked reference table showing the operation or the answer structure is teacher-only, because, in the skill's words, "printing it gives away the thinking."